Expired or invalid API keys, permissions/scopes that were never granted, and OAuth tokens that have not been refreshed are authentication points to rule out when a Claude skill loads yet its MCP calls fail. Before those, Anthropic's guide to building skills has the author confirm that the MCP server shows "Connected" in Claude.ai under Settings > Extensions > [Your Service]. These two checks, connection and then authentication, open the guide's checklist for MCP connection issues.